Tasks and tone do not need separate sections in a Claude system prompt. An enterprise chatbot can be told, in three consecutive bullets, to "Analyze technical documents (TDDs, PRDs, RFCs)", to "Provide actionable insights for engineering, product, and ops teams" and to "Maintain a professional, concise tone". Those bullets form the "Your role:" list that defines AcmeBot, the AcmeTechCo assistant in Anthropic's example of keeping Claude in character.